**Q: So I'm putting together a little dashboard for a Small Business plugin skill, and I want cash on hand front and center. Is there a standard way to show one big figure, and is a label under it enough?**

There is a component for this, and a label alone falls short. The artifact style guide of Anthropic's Small Business plugin defines the stat tile, `.stat-tile`, for the one number that matters, shown large:

```html
<div class="stat-tile">
  <div class="stat-figure">USD 18,240</div>
  <div class="stat-label">Cash on hand</div>
  <p class="stat-context">About 11 weeks of runway at current burn.</p>
</div>
```

`.stat-figure` uses `--font-mono`, `--text-3xl` and `tabular-nums`. Below it come the `.stat-label` and a plain-English `.stat-context` line. According to the guide, the context line is what makes the tile useful, because "a number alone is not an answer."